**Attaching proofs from inside a print shop's agent**

After rendering a brochure proof, a print shop's script adds the PDF to the running session through the Claude API, then removes older attachments. It runs in a `limited` cloud sandbox on Claude Managed Agents (beta) with the session's organization's key.

The removal can stay, because requests that read or delete session resources are unaffected with that key. Adding a file to a session cannot stay: it returns 400. Rotating a repository's token, which the shop's script does monthly for its template repository, returns the same 400. With a key from another organization, either call returns 400 or 403.

These errors arrive in stages from December 14, 2026. The shop should move the add-file and token-rotation calls out of the sandbox even if both succeed today.